**Q: I've got a draft demand from Anthropic's litigation-legal plugin with a dozen tagged citations and not much time. My instinct is to start with the ones marked "verify". Is that the intended order?**

That is the order the `/demand-draft` skill intends. It says citations tagged `verify`, meaning `[web search — verify]` and `[model knowledge — verify]`, carry higher fabrication risk than citations retrieved through a research tool and should be checked first. The skill also forbids stripping or collapsing these source tags. Its reason is that they are the signer's fastest signal about which citations to verify before the letter goes out. Starting with the `verify` items sets priority only; the pre-send verification pass still covers every case, statute and regulation.